# Worked example: which Claude model scored best in a Promptfoo run?

Promptfoo is an open source LLM evaluation toolkit for building automated test suites that set models, hyperparameter choices and prompts against each other. The July 2024 Claude Cookbook guide on retrieval augmented generation uses it for deeper evaluation. This example finds the winning provider, Promptfoo's labeled model entry, in that guide's recorded end-to-end run, using Python and pandas.

First, load the JSON and build a table with one row per test. The rows sit two levels down.

```python
import json
import numpy as np
import pandas as pd

with open("data/end_to_end_results.json") as f:
    data = json.load(f)
df = pd.DataFrame(data["results"]["results"])
```

Next, reduce `provider` and `prompt` to their `label` wherever they are dicts. Each score becomes a percentage, or `np.nan` when none is present.

```python
for col in ["provider", "prompt"]:
    df[col] = df[col].apply(lambda x: x["label"] if isinstance(x, dict) else x)

df["score"] = df["gradingResult"].apply(
    lambda x: x["score"] * 100 if isinstance(x, dict) and "score" in x else np.nan
)
```

Then average by provider and prompt, replace gaps with 0 and take each provider's mean across prompts.

```python
result = df.groupby(["provider", "prompt"])["score"].mean().unstack()
result = result.fillna(0)
result["Average"] = result.mean(axis=1)
print(result["Average"].idxmax(), result["Average"].idxmin())
```

On the recorded data, `idxmax()` returns "3.5 Sonnet: T-0.0", which is Claude 3.5 Sonnet with an average of 85.00%. `idxmin()` returns "Haiku: T-0.0", which is Claude 3 Haiku at 78.00%. After a fresh Promptfoo eval, the file holds new results and the printed labels follow the models that were tested.